**`Organization.Invites.List` and `Organization.Invites.Delete` (Anthropic Go SDK)**

`client.Organization.Invites.List` in the Anthropic Go SDK accepts an `anthropic.OrganizationInviteListParams` query, calls GET /v1/organizations/invites, and returns `*pagination.Page[anthropic.OrganizationInvite]`. `client.Organization.Invites.Delete` takes an invite ID with no params struct, calls DELETE /v1/organizations/invites/{invite_id}, and returns a dedicated type, `*anthropic.OrganizationInviteDeleteResponse`, instead of the invite type.

```go
client.Organization.Invites.List(ctx context.Context, query anthropic.OrganizationInviteListParams) (*pagination.Page[anthropic.OrganizationInvite], error)
client.Organization.Invites.Delete(ctx context.Context, inviteID string) (*anthropic.OrganizationInviteDeleteResponse, error)
```